Before sketching screens for a classroom quiz app on Zoom, a product designer named Hana needs to know how many kinds of participant she is designing for and how a person moves from one kind to the next.

Zoom Apps guest mode has three authorization states, according to the Guest Mode example in the Zoom plugin in Anthropic's knowledge-work-plugins repository. They progress in this order:

```
Unauthenticated ──> Authenticated ──> Authorized
```

An Unauthenticated participant is an external guest with no Zoom identity and gets a limited UI. An Authenticated participant has a Zoom identity but hasn't authorized the app, and can be sent through `promptAuthorize`, the SDK call that asks a user to authorize. An Authorized participant has OAuth tokens and full app access, with all APIs available. Hana therefore plans one screen for each of the three states.